Part 1 of `cold-start-interview`, the setup skill of Anthropic's product-legal plugin (anthropics/claude-for-legal), gives the user two ways to describe the company. One is to paste a link to the company website, its "about" page, its Wikipedia article or its latest 10-K, from which Claude extracts what it needs. The other is a one-sentence version covering what the company sells, to whom, and how: direct sales, channel, marketplace or subscription.